**Comparison: the three JWTs in the sample `AuthSystem`**

Anthropic's guide "Scaling agentic coding across your organization" includes, in its appendix, a sample Python `AuthSystem` class shown as Claude Code's response in a test-driven development example. The class issues three kinds of JSON Web Token (JWT). All three are created the same way, with `jwt.encode(payload, self.secret_key, algorithm='HS256')`, and every payload carries the same four claims: `user_id`, `type`, `exp` and `iat`.

| Token | `type` claim | Lifetime | Created by |
|---|---|---|---|
| Access | `access` | 1 hour by default | `generate_access_token` |
| Refresh | `refresh` | 30 days by default | `generate_refresh_token` |
| Password reset | `reset` | 1 hour | `_generate_reset_token` |

The access and refresh lifetimes are constructor defaults (`access_token_expire_hours: int = 1` and `refresh_token_expire_days: int = 30`), while the reset lifetime is written directly as `timedelta(hours=1)`.

Two methods check tokens, and both decode with `jwt.decode(token, self.secret_key, algorithms=['HS256'])`. The public one, `verify_token`, reports a bad token through a result dictionary instead of raising. It catches `jwt.ExpiredSignatureError` and answers "Token expired", and it catches `jwt.InvalidTokenError` and answers "Invalid token".

The private `_verify_reset_token` adds a test on the `type` claim:

```python
if payload['type'] != 'reset':
    return {'valid': False, 'error': 'Invalid token type'}
```

An access or refresh token therefore cannot be used to reset a password. When this check or the decoding fails, `reset_password` raises `AuthenticationError("Invalid or expired reset token")`. With a good token it goes on to validate the new password, hash it and store it.